**Surely Anthropic can backfill our Activity Feed? The Compliance API was off for two weeks, and I want to reconstruct which Claude files got deleted then.**

Those two weeks can't be reconstructed from the feed. The Compliance API's Activity Feed skips any Files API operation that happens while the Compliance API is off, and the missing records cannot be recovered afterward. Turn it on before you depend on the trail. Even when it's on, the feed has a second gap: it logs uploads, content downloads and deletions from the Claude Console, a CLI sign-in or a Developer API key, but it never logs listing files or retrieving a file's metadata.